`->type` on a caught `APIStatusException` exists so that PHP code can classify Claude API errors programmatically. The exception's full name in the Anthropic PHP SDK is `\Anthropic\Core\Exceptions\APIStatusException`. With the property, a handler distinguishes a `"rate_limit_error"` from an `"overloaded_error"`, and those are only two of the possible types:

```php
try {
    $client->messages->create(...);
} catch (\Anthropic\Core\Exceptions\APIStatusException $e) {
    if ($e->type?->value === 'overloaded_error') {
        echo "Overloaded\n";
    }
}
```